# Decision Guide: Cross-Session Messaging, Subagents, Agent Teams or Channels?

Claude Code has several ways to get information into or between agents. The right one depends on where the information starts and where it needs to go.

| What you need | Feature |
|---|---|
| One of your sessions tells another session something mid-task | Cross-session messaging |
| Messaging within a single session or team | Subagents or agent teams |
| An external event, such as a CI result or a chat message, reaches a session | Channels |
| A whole conversation or its context moves | Resume the session |

**Choose cross-session messaging when both ends are separate Claude Code sessions.** Suppose a session in one worktree lands a breaking change, and a session in another terminal is building on the affected code. Claude can write a warning and deliver it across, either on its own or at your request. The feature needs Claude Code v2.1.224 or later on macOS, Linux and WSL 2, or v2.1.234 or later on native Windows.

**Choose subagents or agent teams when the communication stays inside one session or one team.** The boundary matters for message format. Across sessions, Claude sends plain text and nothing else. Structured agent team protocol messages remain within their team, so a separate session cannot receive them through cross-session messaging.

**Choose Channels when the event comes from outside.** A CI system reporting a result is an external event, and Channels is the feature that pushes such events into a session. Cross-session messaging covers a different case: text written by the Claude in one session for the Claude in another.

One overlap affects permissions. The same `SendMessage` tool serves cross-session messaging, subagents and agent-team teammates, so a deny rule naming `SendMessage` also removes messaging to subagents and teammates.